**The Zoho Analytics connector for Claude only reads raw tables, right? No dashboards?**

No, its reach is described as wider than that. According to the Zoho Analytics Cloud listing in the Claude marketplace, the Zoho Analytics MCP connector can access reports, dashboards, tables and data across connected data sources. Tables are one of four items in that list, and dashboards and reports are named explicitly next to them. The connector is the integration that, in the listing's description, enables AI assistants to interact with business data and analytics using natural language. Note the qualifier "connected": the listing's claim concerns data sources that have been connected.